**The 5-minute-to-1-hour rewrite happens once**

The rewrite that follows a move from the 5-minute to the 1-hour prompt cache duration is a one-time charge on the Claude Messages API. In Anthropic's October 2026 trials on Claude Fable 5.1, Claude Opus 5.5, Claude Sonnet 5.5 and Claude Haiku 5.5, the second 1-hour request read the whole prompt from the cache in 36 of 36 cases. A system prompt cached at 1 hour from the conversation's first request was still read in 12 of 12 cases.